**`archive has no sha256` in `main.log`**

The `main.log` message `archive has no sha256` explains one way a plugin goes missing from the **Plugins** page in Claude Desktop on 3P. It applies to a plugin that a marketplace delivers as an archive. A plugin marketplace is a catalog file named `marketplace.json` that lists Claude plugins, and the fix for this message belongs in that file: add the digest of the plugin's archive to `marketplace.json`.